Mei, a student building a study-notes tool, turned on partial messages in the Claude Agent SDK and printed every message she received. Her screen filled with event objects, and only some of them seemed to hold any of the reply's words.

The text sits three checks deep. First, separate `StreamEvent` messages from the other message types the SDK yields. Second, pull out the `event` field of each `StreamEvent` and look at its `type`. Third, keep only `content_block_delta` events whose `delta.type` equals `text_delta`; those are the ones that contain the actual text chunks. In Python:

```python
if isinstance(message, StreamEvent):
    event = message.event
    if event.get("type") == "content_block_delta":
        delta = event.get("delta", {})
        if delta.get("type") == "text_delta":
            print(delta.get("text", ""), end="", flush=True)
```

This works only when `include_partial_messages` (Python) or `includePartialMessages` (TypeScript) is enabled, since otherwise no `StreamEvent` messages arrive.